Hint cards for an escape-room chain were generated in bulk by Claude, and the developer needs a plain string per card to send to the printer. Printing the raw results shows nested objects instead of text.

With the Message Batches API and the Anthropic Python SDK, the handler branches on `result.result.type`. A `"succeeded"` result holds the message at `result.result.message`, whose `content` is a list of blocks. The `next(...)` expression takes the first block of type `"text"` and falls back to an empty string when there is none.

```python
for result in client.messages.batches.results(message_batch.id):
    match result.result.type:
        case "succeeded":
            msg = result.result.message
            text = next((b.text for b in msg.content if b.type == "text"), "")
            print(f"[{result.custom_id}] {text}")
```

Further cases cover `"errored"`, `"canceled"` and `"expired"`. The `match/case` syntax requires Python 3.10 or later; earlier versions use an `if/elif` chain that begins `if result.result.type == "succeeded":`.